Omar's genealogy agent chases ancestors through dozens of archive lookups and reasons after each record comes back. Tired of tuning numbers, he types a string of nines as the reasoning allowance, intending it to mean "no limit." The Claude API answers with a 400 `invalid_request_error`:

```text
`thinking.budget_tokens` should not exceed maximum possible tokens in the context window.
```

His agent combines extended thinking, the deprecated fixed-budget setting, with the `interleaved-thinking-2025-05-14` beta, which lets Claude think after tool results on the models where interleaving works. With that beta, this error means that the budget is larger than the model's context window.

The fix is to lower `budget_tokens` to the context window size of the model he calls, or less. Omar should also check his model choice: Claude Opus 4.6 (`claude-opus-4-6`) ignores the beta, and adaptive thinking is the route there.